One edited conversation can produce two outcomes on Claude Fable 5.2. Sent through the Message Batches API, its invalidated thinking blocks are dropped by default. Sent through the Messages API, the request is rejected by default. To get the dropping behavior from the Messages API as well, use the beta header `thinking-binding-controls-2026-08-01` and this setting:

```text
thinking.block_binding.prefix_mismatch_behavior: "drop_block"
```

Anthropic advises checking output token counts on your real workloads first, rather than assuming the setting is free to rely on.